**Opening the perimeter for the data itself**

Gareth keeps a brewery's sales exports in a Cloud Storage bucket, in a project that sits behind a Google service boundary. He wants Claude to read those files from the finance team's Slack channel and needs to know whom to let in.

For a Claude Tag Google Cloud identity connection, calling a Google API through a VPC Service Controls perimeter needs an ingress rule if the perimeter restricts that API. The rule covers the API Claude calls, here `storage.googleapis.com`, in the project that holds the resource. It allows the service account when the connection names one, and the federated identity when it doesn't. The source is any source (`*`).

IAM roles still decide what the identity can read or change. The rule admits the identity from any network, so the perimeter doesn't stop someone who steals its credentials.